The `k12-lesson-plan-creation` skill for Claude for Teachers treats structural variety in a math problem set as required, not optional. Before writing the practice problems (`shared.p1`..`pN`), Claude is told to enumerate the standard's structural cases. The span runs from the baseline case, the one every student must clear, to the structurally hardest case, the one students most often get wrong. Every enumerated case must then be a numbered, required problem or the exit ticket, and the case is named in that problem's `teacher` facet.